A trial run is all that a food-delivery startup's new hire has in mind. She wants to connect a test copy of the menu server to claude.ai, and the handiest machine is the VM where a colleague connected the live one months ago.

Both connections are Claude Enterprise MCP tunnel stacks on Docker Compose, and the reference deployment begins with this command:

```bash
mkdir -p mcp-tunnel/config && cd mcp-tunnel
```

Her colleague's stack already runs from a directory named `mcp-tunnel`. Deploying under the same name on that host replaces the running stack's containers and can overwrite its files, so the experiment would displace the live connection.

Before creating anything, she checks whether the host runs a tunnel stack from a directory of that name. Since it does, she gives the trial a different install name and only then writes its `.env` and `docker-compose.yaml`.